A local Claude Code session, run in a terminal or editor, is typically synchronous. The user makes a request, waits for Claude to respond, reviews the changes and then makes another request. This loop gives fine-grained control, but it requires the user's attention throughout. A cloud session, which runs on cloud infrastructure, differs in that Claude works independently on an assigned task.